**`POST /v1.0/servicePrincipals` for Claude's Microsoft 365 connector**

This Microsoft Graph request adds a service principal, the service-level identity of an app registration, to a tenant. Manual setup of the Microsoft 365 connector for Claude sends it twice from Microsoft Graph Explorer, and both principals are required.

M365 MCP Client for Claude:

```
POST https://graph.microsoft.com/v1.0/servicePrincipals
{"appId":"08ad6f98-a4f8-4635-bb8d-f1a3044760f0"}
```

M365 MCP Server for Claude:

```
POST https://graph.microsoft.com/v1.0/servicePrincipals
{"appId":"07c030f6-5743-41b7-ba00-0a6e85f37c17"}
```

Granting admin consent for each app is the next step.